A newsroom developer named Tomás has already connected Claude to his paper's archive: the model asks for a lookup, his server runs it, and he sends back the answer. Now he wants to add searching the web and assumes he must write the same loop again.

That assumption needs checking first, because the Claude Messages API has two types of tools, client tools and server tools. The loop that Tomás knows, in which the model returns a `tool_use` block, the developer runs the tool, and a `tool_result` block carries the result back, describes client tools such as his archive lookup. Server tools are different: each has its own behavior and its own documentation. The web search tool is one of them. Tomás should keep his loop for the archive tool and follow the web search tool's documentation for the new feature.